Check for `schema_enforcement_failed` on the final message that the Claude SDK tool runner (beta) returns. Models later than Claude 5.5 can use this stop reason for the rare response that doesn't match your schema. The retry is a new runner whose messages leave out the failed turn. With a JSON output format, the runner can raise a parse error instead. In Python, given an existing `runner`:

```python
final_message = runner.until_done()
if final_message.stop_reason == "schema_enforcement_failed":
    print("Start a new runner without the failed turn.")
```